**One subscription or pay-as-you-go for Claude Code**

An organization that wants its developers to have both Claude Code and claude.ai on one subscription, without operating any infrastructure, should connect Claude Code through Claude for Teams or Enterprise, which is also the recommended default. Different priorities point elsewhere: when the organization is API-first, or wants to be billed on a pay-as-you-go basis, the provider to pick for Claude Code is Claude Console.